**Three differently worded Claude Tag errors, one response**

An office manager, Felix, is writing a cheat sheet for coworkers who use Claude in Slack. He has collected three messages and assumes each needs its own procedure: one starting "I hit repeated API server errors", one starting "Claude is over capacity right now", and one starting "I hit API rate limits".

A single entry covers all three. In Claude Tag, the Claude app for Slack channels and DMs, the over-capacity and rate-limit messages behave the same way as the repeated-server-errors message. When the message says Claude will retry automatically, a coworker can just wait, and mentioning `@Claude` in the same thread retries sooner. The wait Claude names grows with each retry.

Felix should add one caveat: once the retries run out, the message asks for a mention, and someone has to mention Claude in that thread to continue.